# Questions and answers: taking inventory of WIF federation rules

These answers cover federation rules (`fdrl_...`) in Workload Identity Federation (WIF) on Claude Platform. A rule binds an issuer, which is a registered OIDC provider, to a service account. The rules are managed through the Admin API.

**How do I see the rules from Python?**

Call the list method and loop over the result:

```python
client = anthropic.Anthropic()

for rule in client.organization.federation.rules.list():
    print(f"{rule.id}: {rule.name}")
```

Adding `issuer_id="fdis_01ABCDEFabcdef0123456789XY"` narrows the output to one issuer.

**We have more than 20 rules. Does the loop stop early?**

It continues. Twenty is the default page size, and the Python `for` loop requests more pages as it needs them. The equivalents are `for await` in TypeScript, `ListAutoPaging()` in Go, `autoPager()` in Java, `Paginate()` in C#, `auto_paging_each` in Ruby, `pagingEachItem()` in PHP and `auto_pager()` in Rust. The `ant` CLI fetches further pages too.

**What happens underneath?**

A rules response has the form `{"data": [...], "next_page": "..."}`. The next request sends that `next_page` cursor as its `page` query parameter. The `limit` parameter sets the page size anywhere from 1 to 100. Issuer and service-account lists accept the same two parameters.

**How do I retire a rule I no longer need?**

```python
rule = client.organization.federation.rules.archive("fdrl_01ABCDEFabcdef0123456789XY")
print(f"archived_at: {rule.archived_at}")
```

The returned rule includes `id` and `archived_at`.

**Can I retire its issuer or service account before the rule?**

No. As long as a live rule points at either one, the attempt to archive it returns `400`. The rule has to be archived ahead of them.